`anthropic-workspace-id` is the request header that selects a workspace on Claude Platform on AWS. Whether the caller may use that workspace is decided by identity and access management (IAM) policies, which grant or deny access by naming the workspace's Amazon Resource Name (ARN). The Claude Console is not bounded in the same way. One Console session covers the entire organization, and some Console pages bypass IAM checks.